Onboarding measured in hours and days rather than weeks was one of the results that Anthropic's customer case study attributed to a company's engineering rebuild on Claude. The shorter ramp-up applied to new hires across the whole organization. The company was Deepgram, the maker of real-time speech-to-text, text-to-speech and a Voice Agent API with Claude built in.